**Sounding like a new hire instead of a form**

"What's the deal with" and "tell me how your practice works" are the phrasings Claude is asked to use when interviewing someone about their IP practice, while "please provide" and "configure your settings" are the ones to avoid. The intended impression is a warm, curious new hire who arrived prepared, as opposed to a form being filled in. These tone instructions belong to the cold-start-interview skill, which writes the practice profile for the ip-legal plugin in Anthropic's claude-for-legal repository.